Working through a cleanup checklist for an airport parking operator's space-availability assistant, a developer reaches "delete the old one" and finds only a single stored credential in the cluster. An automated tool writes its value.

He shouldn't delete it. The install is an MCP tunnel for Claude Enterprise on Helm, where a secrets tool writes the connect token into a Kubernetes Secret. Replacing the token in this setup keeps that Secret: the tool writes the new token, you confirm that the Secret holds it, and you restart the pods by changing `tunnel.tokenVersion` to any new value and applying the change. The switch is done when no old pod is left and each new pod is Ready.

The step that deletes an old Secret after an Owner revokes the old token covers only clusters where a new Secret was created. This cluster never received one.